Omar maintains a deployment agent for a small web agency, and its shell has ended up in a messy state partway through a job. He wonders how the shell can be started over cleanly. The agent uses the `bash` tool of the `agent_toolset_20260401` toolset in Anthropic's beta Managed Agents API, and that tool runs commands in a persistent bash session on the runner side.

The tool's input has an optional boolean, `restart`. A call with `restart` set to true and no `command` field reboots the session instead of running a command:

```json
{
  "restart": true
}
```

After that, subsequent calls without `restart` run against the fresh session. This is the only case in which `command`, the shell command to execute, is left out of a `bash` tool input.